To turn several table-heavy earnings PDFs into reports with matching structure, a developer can send each file's pages as images to a separate Claude Haiku 5.5 call. Each call returns Markdown under numbered headings that cover the document's identity, quarterly net sales, sales by category, sales by reportable segment, key contributors to changes and supplementary context. The Claude Cookbook demonstrates this on Apple's 2023 financial statements in the recipe "Using Haiku as a sub-agent", published March 13, 2024, where one sub-agent handles each quarter's PDF.